Oskar, a freelance mobile developer, tags @claude on an issue and asks it to add a step to the file that defines his automated build. Claude has edited plenty of his source files before, yet this change doesn't get made.

The file is a workflow file, and the Claude Code GitHub Action (anthropics/claude-code-action) won't update those. The GitHub App for Claude has no workflow write access, for security reasons. Withholding it prevents Claude from modifying CI/CD configurations, where a change could potentially create unintended consequences.

Rephrasing the request won't help, since the limit lies in the app's access. Oskar has to edit the workflow file himself. The action's FAQ leaves the question open for later: "This is something we may reconsider in the future."